Claude's text watermarking is applied at the model level. As a result, text that a supported Claude model generates carries the embedded watermark regardless of the Claude product or surface that produced it, and this includes access through the cloud partners AWS, Google Cloud, and Microsoft Foundry. Two caveats apply: Claude Opus 3 marking is limited to first-party surfaces, and Opus 4.6, Opus 4.5, Opus 3, Sonnet 4.6, Sonnet 4.5, and Haiku 4.5 may not reliably carry the watermark with non-default temperature, top_p, or top_k.